**I figured the old token keeps working for a while after rotation, so I planned to click Rotate token on Friday and update the VMs on Monday. OK?**

That plan is risky, since the old token gets no overlap period. For Claude Platform MCP tunnels (research preview), clicking **Rotate token** in the Claude Console invalidates the current tunnel token immediately. From that moment until a host has the new `TUNNEL_TOKEN` and a restarted cloudflared, any restart of its cloudflared container, whether from a crash or a host reboot, leaves it unable to reconnect. Rotate when you can update all hosts right away. On each Docker Compose host, run this from `mcp-tunnel/`:

```bash
export TUNNEL_TOKEN='eyJ...'
docker compose up -d cloudflared
```